**Creating, cancelling and reviewing Zoom data requests**

Creating a data export or deletion request through the Zoom API takes the granular OAuth scope `data_request:write:request:admin`. Cancelling a data deletion request takes the delete scope, `data_request:delete:request:admin`, and the history of data requests is listed with `data_request:read:history:admin`. Unlike the Zoom dashboard scopes, which come in `:admin` and `:master` pairs, these are listed with `:admin` alone. They appear in the Data Requests table under Zoom Account in `granular-scopes.md`, a file of the partner-built Zoom plugin in Anthropic's knowledge-work-plugins repository.